A freelance programmer wiring up sales-call analytics has confirmed that her callback address is public, uses HTTPS and is subscribed to the right event, yet her bot still gives up waiting for Zoom's start notice.

The RTMS Bot guide in the partner-built Zoom plugin (Anthropic's knowledge-work-plugins repository) has three further steps for when `waitForRTMSWebhook()`, the function that waits for the `meeting.rtms_started` webhook, times out. RTMS means Real-Time Media Streams.

First, she should verify that RTMS was actually started, by checking the Zoom client or the REST API response. Second, if the meeting starts later than expected, she should increase `webhook_wait_timeout_ms`. Third, she can test webhook delivery directly:

```bash
curl -X POST YOUR_WEBHOOK_URL
```

These checks matter because the bot has no polling fallback: without the webhook, RTMS is unavailable to it.